**Do I have to clone my agent to keep running version 1 after updating it? New Claude Managed Agents sessions keep picking up the latest.**

No clone is needed. New sessions use the latest version because a string agent ID means exactly that. In Claude Managed Agents (beta), you pin a session to a version by passing `agent` as an object with `type`, `id` and `version`. In Python:

```python
pinned_session = client.beta.sessions.create(
    agent={"type": "agent", "id": agent.id, "version": 1},
    environment_id=environment.id,
)
```

This session runs version 1 of the agent even when newer versions exist. Pinning gives you exact control over which version runs, and it lets you stage the rollout of new agent versions independently. Expect to adapt most standard session samples on Amazon Bedrock.